**`--designs-json` in `quickdesign meta publish`**

`--designs-json` is a flag of the QuickDesign CLI command `quickdesign meta publish` that enables per-design customization, for example a different caption on each Meta ad. It points to a JSON file holding an array of objects. Each object carries the fields `design_id`, `caption`, `headline`, `cta_type` and `target_url`.

```bash
quickdesign meta publish … --designs-json ./ads.json
```

```
[{"design_id":1234,"caption":"…","headline":"…","cta_type":"SHOP_NOW","target_url":"…"}, …]
```